**SSO and identity setup timeline for Claude Enterprise**

SSO (single sign-on) and identity setup for a Claude Enterprise organization involves waiting periods. For domain verification, allow 24–48 hours for DNS changes to propagate globally, though many take effect within 10 minutes. For SCIM provisioning, the sync interval depends on the provider: Microsoft Entra ID pushes changes approximately every 40 minutes, and Okta syncs more frequently. Once SSO is turned on, existing users are forced to log out and log back in.